To take back a plugin you submitted to your Claude organization's library, act while the request is still waiting for review, because that is when withdrawing is offered. To learn whether the request is pending, was denied, or has been published, you look in the same place. On Team and Enterprise plans, both the status and the withdraw option are on the plugin's own page.